Farah wants Claude Code to run shell commands more freely, but she worries about a command reaching files outside her project or contacting the network. Her workaround has been copying the project to a spare laptop.

Running `/sandbox` opts into Claude Code's open-source sandbox runtime. It runs on her own machine and supports both file and network isolation, which improves safety while reducing permission prompts. Three modes are available:

- Sandbox BashTool, with auto-allow
- Sandbox BashTool, with regular permissions
- No sandbox

Farah picks one of the first two, depending on whether she wants auto-allow or regular permissions for sandboxed commands.

Sandboxing is off by default, and an organization's policy may disable it. If `/sandbox` returns "not available," her administrator has likely not enabled it for the workspace. Running `/help` shows what is actually available in her session.